The pager keeps waking Fatima, the on-call engineer for a chat product built on the Claude SDK. Her rule fires whenever a traced step is not marked OK, and most pages come from streams that turn out to be fine.

Claude's OpenTelemetry spans, currently in beta, call for narrower rules. She should alert on two conditions: a span status of `ERROR`, and the attribute value `anthropic.message.stop_reason=max_tokens`.

`UNSET` status on stream spans and event-stream spans is normal and should not page anyone. For example, a Claude Managed Agents event stream has no natural end, so closing it counts as a cancel rather than a success, and every `anthropic.sessions.events.stream` span shows `UNSET` instead of `OK`. Fatima replaces "not OK" with the two specific conditions. Since attributes can change between beta versions, she rechecks the rule after SDK upgrades.